**Q: I thought Claude's browser tasks could only be launched from the desktop app. Can I kick one off from my phone while I'm away from my desk?**

Yes, you can start browser tasks from the web or from your phone as well. The built-in browser belongs to Claude Desktop, which supports it on macOS, Windows, and Linux (beta). It becomes available on web and mobile when the desktop app is online, so the app needs to be open and online on your computer.

If the task reaches a login page, one more condition applies. For tasks started on claude.ai or in the Claude app, the secure sign-in form for entering your sign-in details needs Claude Desktop on macOS or Windows.